# Self-test: name the Anthropic SDK from one line of code

Each fragment below comes from a first program for the Claude API. Identify the language, then compare with the answer.

**1.** `client.Messages.New(context.Background(), anthropic.MessageNewParams{...})`
Go. This is how the Go SDK sends a Messages API request. The call returns `message, err`, and the starter program exits through `log.Fatal(err)` if `err != nil`.

**2.** `await client.Messages.Create(new MessageCreateParams {...})`
C#. The capital letters and the `MessageCreateParams` object separate it from TypeScript's `await client.messages.create({...})`.

**3.** `client.messages.create(...)` with no `await` in front
Python, whose starter program assigns the result straight to `message`.

**4.** `{"role": "user", "content": "..."}`
Python as written. The TypeScript SDK takes a user message as a plain object with the same `role` and `content` keys, so the shape belongs to both.

**5.** `new UserMessageParam { Content = "..." }`
C#, for a user message.

**6.** `anthropic.NewUserMessage(anthropic.NewTextBlock("..."))`
Go again. The value is an element of a `[]anthropic.MessageParam` slice.

**7.** `using Anthropic.Models.Messages;`
C#. It follows `using Anthropic;` at the top of `Program.cs`, the file whose contents are replaced after `dotnet new console -n ClaudeQuickstart` creates the console project. The same file prints every text block of the reply with `Console.WriteLine(textBlock.Text)`.

**8.** `go get github.com/anthropics/anthropic-sdk-go/v2`
Go's install command. A TypeScript project would run `npm install @anthropic-ai/sdk`, and a C# project would run `dotnet add package Anthropic`.

**9.** `block.AsAny().(anthropic.TextBlock)`
Go's test for a text block while looping over a reply's content blocks. C# does that job with `block.TryPickText(out var textBlock)`.